A Safety Case in Enterprise Frontier Safeguards (EFS, in beta) is made up of identifiers and details. Examples of those details are status, timestamps, policy categories, any enforcement action taken, and references to the related Transcripts, which are readable copies of prompts and responses. The Safety Case points to those Transcripts and never contains the prompts or responses themselves.